A PHP developer who labeled Claude API batch requests in snake_case might expect to read the label back the same way. In the Claude PHP SDK the two sides are not symmetrical. A request in a message batch can be keyed with `custom_id` or `customID`, while a result entry from `resultsStream()` has one property name for that ID, and it is `customID`.

```php
$requests = [['custom_id' => 'doc-42', 'params' => [...]]];

// later, for each $entry from $client->messages->batches->resultsStream($batch->id):
$id = $entry->customID;  // 'doc-42'
```